While writing an agent that sorts a genealogy society's scanned record descriptions, Emeka uses two products with related roles. He writes his code in Claude Code, and the finished agent runs on the Claude Agent SDK. He expects one pot of money to pay for both.

The monthly API credits from his Claude Ultra plan pay for only one of them. On Max, Ultra, and Team plans, the credits cover the Claude Agent SDK, so the sorting agent can draw on them when it runs in the Claude Console organization linked to his plan. Claude Code isn't covered, and neither is extra usage in the Claude apps.

Claiming the credits also leaves his plan's usage limits in Claude and Claude Code as they were. His coding sessions get no additional room from the $200 USD monthly credit.